**Test plan: a chat interface that renders Claude Sonnet 5.6 and Claude Opus 5.6 streams**

Scope: a TypeScript event handler fed by Claude API streams from these two models. Requests carry `thinking: { type: "adaptive", display: "summarized" }` unless a case says otherwise. The `view` object is the application's own renderer.

```typescript
switch (event.type) {
  case "content_block_start":
    if (event.content_block.type === "thinking") view.header("Thinking");
    if (event.content_block.type === "text") view.header("Response");
    break;
  case "content_block_delta":
    if (event.delta.type === "thinking_delta") view.append(event.delta.thinking);
    if (event.delta.type === "text_delta") view.append(event.delta.text);
    break;
}
```

1. **Headers.** A `content_block_start` event whose block type is `"thinking"` or `"text"` produces the matching header.
2. **Payload fields.** A `thinking_delta` is read from `event.delta.thinking`, and a `text_delta` from `event.delta.text`. Swapping the fields must fail the test.
3. **Summary timing.** The test must not expect summary text while a thinking block is open. Claude Opus 5.6 and Claude Sonnet 5.6 deliver a summary only when its thinking block finishes.
4. **Rejected setting: off.** A request with thinking set to `disabled` returns a 400 on both models.
5. **Rejected setting: budget.** A request containing `budget_tokens` returns a 400 on both models. Cases 4 and 5 hold for Claude Opus 5.5 as well, since all three models accept adaptive thinking only. The interface therefore offers no thinking toggle or budget slider for them.
6. **Tool input timing.** With a tool that lacks `eager_input_streaming: true`, expect the `input_json_delta` events, which carry the tool's input, in one burst at the end, because the API buffers each input parameter.